Picking a `model` value for a Messages API request that involves a browser your application runs means choosing from a set list. Haiku has one option, `claude-haiku-5-5`. Sonnet offers `claude-sonnet-5`, `claude-sonnet-5-5`, and `claude-sonnet-5-6`. For Opus, there are `claude-opus-4-8`, `claude-opus-5`, `claude-opus-5-5`, and `claude-opus-5-6`. Mythos contributes `claude-mythos-5`, `claude-mythos-5-1`, and `claude-mythos-5-2`, while Fable adds `claude-fable-5`, `claude-fable-5-1`, and `claude-fable-5-2`. These are the models supported by the browser use tool on Claude Platform.